A runbook for a construction-estimating agent needs the exact repair commands, in order. The agent is built on self-hosted Claude Managed Agents, and Google Kubernetes Engine (GKE) stopped listing Agent Sandbox `v1alpha1` before this environment moved to `v1beta1`, so the sandbox chart has to be reinstalled.

From the top directory of the release archive that matches the server, run:

```bash
kubectl -n cma delete sandboxtemplates,sandboxwarmpools --all
kubectl -n cma delete secret -l owner=helm,name=cma
helm install cma kubernetes/chart --namespace cma -f cma-values.yaml --wait
kubectl -n cma rollout restart deployment
```

The first line removes the objects that Helm can't update, and the second removes Helm's history. The last two install the chart again and restart the deployments.

For any environment with its own names, substitute its namespace, values files, `--set` options, and Helm release. The release name appears twice: after `helm install` and in the `name=cma` selector. If the install fails, don't run `helm uninstall`, which deletes the sandboxes' network policies.